The install location of Claude Desktop for macOS can be either of two folders: `~/Applications`, the user's Applications folder, or `/Applications`, the system Applications folder. Which one holds the app affects update permissions. A copy in the user folder updates without administrator privileges, whereas a copy in the system folder requires administrator access and write permissions. Administrators check this location when users cannot update Claude Desktop.